Answering a slow tool call at once with `status: "running"` and delivering its result later is safe for preserved thinking on the Claude API. These two kinds of async-tool results, running and late, are both accepted. Some other edits can be rejected, and no single consequence holds for every model, so code should not assume one. The test in question is the preserved-thinking prefix check.